To document a rebalance from start to finish, a memo can move from the client's goals and investment policy statement (IPS) to the trigger, the adjustments, taxes and costs, alternatives, restrictions, data concerns and sign-off. Claude for Financial Advisors, an Anthropic plugin, follows that order in its Rebalance Rationale Memo template. The headings are Client Objective & IPS Reference, Trigger for Action, Adjustments & Rationale, Tax & Cost Considerations, Alternatives Considered, Client Restrictions Honored, Open Data-Quality Items (numbered 6a) and Approval.